A revenue operations manager at a software company already works in Claude most of the day. She wants to handle lead assignment and meeting questions there too, by typing what she needs in ordinary sentences.

The LeanData MCP fits this. It is a plugin listed in the Claude marketplace, and its listing describes its purpose in one line: "Connect Claude to LeanData to administer pools, manage meetings, and audit routing." Specifically, it connects Claude to LeanData Orchestration and Scheduling, so that LeanData can be run conversationally.

To start, she opens the plugin's page at https://claude.com/marketplace/plugins/leandata-mcp and selects "Add to Claude". After that, her requests take the form of plain prompts. One example the listing gives is "Why did the jane.doe@acme.com lead go to Alex?", which asks how a particular lead was routed.